Sixty requests per minute is the budget that a Claude Enterprise organization has for all of its Plugins API calls that create, change, or delete something. The count is kept per organization and pooled across those calls, so a script that uploads versions shares its allowance with any other write requests sent in the same minute. Uploads through the Claude Plugins API's Create Plugin Version endpoint fall under this shared limit.